**How many tools come with the CB Insights plugin for Claude, and how are they named?**

Its Claude marketplace listing shows 15 tools. Twelve of them share the prefix `get_company_`, followed by a topic, as in `get_company_funding` or `get_company_profile`. The remaining three fall outside that naming pattern:

```
api_chatcbi
api_rag
company_advanced_search
```

Note that `company_advanced_search` has "company" in its name but doesn't begin with `get_company_`, so it isn't one of the twelve. The plugin itself carries the tagline "Predictive intelligence on private companies."